A city parking app drafts replies to drivers' questions using Claude Models on Google Cloud (Anthropic managed). Its Ruby developer was handed a workspace ID in a chat message and cannot tell whether it belongs in the code or in the server's settings.

Either place works. The Anthropic Ruby SDK serves this offering through `Anthropic::GoogleCloudClient`, a client that is in beta. The class is already inside the main `anthropic` gem, and the `googleauth` gem has to be installed as well.

In code, the ID goes to the constructor as `workspace_id:`:

```ruby
anthropic = Anthropic::GoogleCloudClient.new(workspace_id: "your-workspace-id")
```

In the server's settings, it goes into an environment variable:

```bash
export ANTHROPIC_GOOGLE_CLOUD_WORKSPACE_ID="your-workspace-id"
```

For the parking app, the variable keeps the ID with the rest of the deployment configuration.